**Retiring a hand-made table of team IDs**

Amara keeps a spreadsheet meant to translate team identifiers between her game studio's Claude activity data and its cost data. She does not need it.

The legacy per-user cost report on Claude Enterprise, `GET /v1/organizations/analytics/user_cost_report`, returns `rbac_group_id`, the RBAC group (team) that usage is attributed to, in the tagged `rbac_group_...` spelling. The activity resources use the same spelling, so one team has one ID across resources. The field is populated only when `rbac_group_id` is in `group_by[]`.

```bash
curl -G https://api.anthropic.com/v1/organizations/analytics/user_cost_report \
    -H 'anthropic-version: 2026-10-21' \
    -H "Authorization: Bearer $ANTHROPIC_API_KEY" \
    -d 'starting_at=2026-09-01T00:00:00Z' \
    -d 'group_by[]=rbac_group_id'
```

Amara can take a returned ID and pass it unchanged in the `rbac_group_ids[]` filter to narrow a later request to that team. Her key needs the `read:analytics` scope. New integrations should be built on `GET /v1/organizations/analytics/cost`.